**Runbook: shipping a new version of a subagent (Python SDK)**

Use this procedure after you change an agent that another agent delegates to in Claude Managed Agents (beta). The code uses the `multiagent_20261001` type, which Amazon Bedrock does not offer.

**Starting point.** A researcher declares its own GitHub MCP server together with the matching toolset, and a lead agent lists the researcher by ID:

```python
research_agent = client.beta.agents.create(
    name="researcher",
    model="claude-haiku-5-5",
    mcp_servers=[
        {"type": "url", "name": "github", "url": "https://api.githubcopilot.com/mcp/"},
    ],
    tools=[{"type": "mcp_toolset", "mcp_server_name": "github"}],
)

lead_agent = client.beta.agents.create(
    name="lead",
    model="claude-opus-5-6",
    tools=[{"type": "agent_toolset_20260401"}],
    multiagent={
        "type": "multiagent_20261001",
        "subagents": {
            "type": "enabled",
            "predefined_agents": [{"type": "agent", "id": research_agent.id}],
        },
    },
)
```

**Step 1: update the researcher.** Expect no change in delegation yet. The lead's configuration, including its list, was snapshotted when the lead was created, so it remains pinned to the researcher version that was resolved at that moment. Agents named in `workflows.predefined_agents`, the list that background workflows draw on, are pinned in the same way.

**Step 2: check that the new version has no `multiagent` setting.** An agent can delegate only one level down. If either list references an agent that has `multiagent` set, the lead's create or update request fails with a 400 validation error.

**Step 3: update the lead and send the list.** Its `subagents.predefined_agents` must reference the newer version. An entry of the form `{"type": "agent", "id": agent.id, "version": agent.version}` names a version explicitly.

**Common mistake.** Updating the lead without sending `predefined_agents` moves nothing. An update that omits the list keeps the versions that were already pinned, so the lead continues to delegate to the older researcher.